To inspect one particular moment in data that changes over time, a user drags the slider to that point, and to follow the change as it happens, the user plays the sequence and pauses it as needed. Both actions are part of viewing an animation made with Claude Science in Claude. They work in the interactive viewer on a computer, in a chat outside the new version of projects (beta), which doesn't offer animations.